Operators of a Java-based shipping-quote service want a dashboard counter for how often Claude loses earlier reasoning mid-conversation. The developer's first attempt guesses at it by logging every model change and every history edit.

The Claude API can report it directly. Send the `thinking-binding-controls-2026-08-01` beta header, and the response lists each dropped thinking block (a piece of the model's stored reasoning) in a top-level `input_transformations` array. It covers two causes:

- Blocks dropped because `thinking.block_binding.prefix_mismatch_behavior` is set to `"drop_block"` and a Claude Fable 5.2 or Claude Mythos 5.2 request failed the prefix check, meaning content before the block had changed.
- Blocks that the model can't read after a switch, such as Claude Fable 5.2 back to Claude Fable 5.1.

In Java the field is spelled `inputTransformations`, as it is in PHP. C# and Go use `InputTransformations`.